Checking a stored user profile from a shell takes one curl command against `api.anthropic.com`. Set `USER_PROFILE_ID` to the profile's ID (`uprof_...`) and `ANTHROPIC_API_KEY` to your key, then run:

```bash
curl https://api.anthropic.com/v1/user_profiles/$USER_PROFILE_ID \
    -H 'anthropic-version: 2026-10-21' \
    -H "Authorization: Bearer $ANTHROPIC_API_KEY"
```

The key travels in the `Authorization` header after the word `Bearer`. The call returns the record of an entity your platform serves, and the Claude API endpoint it reaches is Get User Profile.